Switch off the Slack claude.ai connector with the per-project toggle in Claude Code's `/mcp` panel, and Claude Code saves the choice in `~/.claude.json` under the connector's display name, `claude.ai Slack`. The same list takes several kinds of Model Context Protocol (MCP) server: ones you configured, ones from plugins, ones your organization supplies through managed settings, built-in servers that are on by default, and the claude.ai connectors Claude Code fetches itself. Claude Code makes no connection to any such server on it. This opt-out list is `disabledMcpServers`.